**I deleted an agent's file and ran `ant apply --force`, figuring that would remove the agent. Wrong flag?**

Yes, the one you want is `--prune`. The two `ant` CLI flags solve different problems with Claude API resources:

- `--prune` removes resources that are listed in the lockfile, `claude-lock.json`, but are no longer declared in any file. It archives them, or deletes them in the case of a skill.
- `--force` makes the apply go ahead even where a resource was changed, archived or deleted outside your files, for example in the Claude Console.

```bash
ant apply --prune
```

Without `--prune`, deleting a file leaves its resource in place with a warning.